The agent template in the Claude Managed Agents host-side secret pattern declares the tool and carries no credentials for it. A TypeScript declaration for a Linear GraphQL tool gives a type, a name and an input schema:

```ts
tools: [{ type: 'custom', name: 'linear_graphql', input_schema: { /* query, vars */ } }]
```

The Linear key lives only in the orchestrator, the process on your side that reads the session's event stream and executes the call when the agent uses `linear_graphql`.